**`stop_reason` is `"refusal"`, but the response also has a `compaction` block. Which user turn do I strip out?**

That case isn't a refused conversation turn. On Claude API message threads (beta header `message-threads-2026-08-12`), a refused response that carries a `compaction` block means the summary was the thing refused, and the API stored nothing.

The standard refusal procedure is to abandon the thread and create a new one without the turn that caused the refusal. It exists because the API might be holding the refused turn where a continue request can't remove it. With a refused summary there is no stored turn, so that procedure doesn't apply. Have your refusal handler look for a `compaction` block first and treat those responses as a separate case.